# How to create a workspace that already uses your bucket

Customer-owned storage, part of Enterprise Frontier Safeguards (EFS, beta), keeps a workspace's Sealed Safety Data in a bucket in your own cloud account. With the Admin API and an Amazon S3 bucket, you can attach the bucket at the moment the workspace is created.

1. **Build the settings.** Use the `inference_data_privacy` settings that you would send to attach a bucket to an existing workspace. The Java and PHP SDKs call the field `inferenceDataPrivacy`, and the C# and Go SDKs call it `InferenceDataPrivacy`.
2. **Send them in a Create Workspace request.** The new workspace is on EFS even when your organization has Legacy Zero Data Retention (ZDR). The attach still needs time to take effect.
3. **Check for codes that mean no workspace was made.** They are `approval_required`, `baa_confirmation_required`, `human_review_on_with_external_storage`, `transcripts_storage_required`, `authorization_check_unavailable` and `grant_required`. The first four carry the meanings they have on an attach request. After `authorization_check_unavailable`, pause for the number of seconds in the `Retry-After` header, then resend.
4. **Handle `grant_required` by organization type.** An Anthropic approval limited to specific workspaces doesn't extend to a new one. With Legacy ZDR, contact your Anthropic account team. Without it, create the workspace with no bucket, ask the account team to get it approved, and attach the bucket afterward.
5. **Never resend after `workspace_created_incomplete`.** That code means the workspace exists.

To make this setup mandatory, an organization can set a policy for new workspaces that requires customer-owned storage for each new workspace keeping Sealed Safety Data.